A consultant is demonstrating automated request review to a small health plan next week, and the plan has not yet written any letter layouts. She wonders whether the demonstration will stop at the notification step. She is using the Prior Authorization Review skill, a Claude Code skill in anthropics/healthcare.

The skill has a fallback for this case. During Subskill 2 (Decision & Notification), it searches its templates folder for a custom letter template whose file name contains a decision type keyword. If no custom template is found, the skill generates the notification letter based on the decision type and the available data. She can run the demonstration with no custom templates. Later, the plan can add a file such as `approval.txt`, and the skill will use that matching template for approval letters.